Looking at his server's tool list, a hobbyist game developer named Olek notices that the address of his dice interface appears twice. He wrote it once and wonders whether he has created a duplicate by mistake.

Nothing is wrong. Olek registered the tool with `registerAppTool`, a JavaScript server helper from the MCP Apps SDK (`@modelcontextprotocol/ext-apps`, verified at version 1.7.5) that wraps the MCP SDK's `registerTool` and fills in UI metadata. He passed only this:

```js
_meta: { ui: { resourceUri: DICE_UI } },
```

where `DICE_UI` is `'ui://quickstart/dice'`. The helper writes the URI under `_meta.ui.resourceUri` and also under the legacy flat key `ui/resourceUri`. The `tools/list` entry therefore shows both:

```text
"_meta":{"ui":{"resourceUri":"ui://quickstart/dice"},"ui/resourceUri":"ui://quickstart/dice"}
```

Both keys name the same resource, the HTML that an MCP Apps host renders for the tool inside a Claude conversation.